Testing order-to-cash controls under SOX 404 calls for the value `revenue-recognition`, while procurement and AP controls use `procure-to-pay` or its short form `p2p`. Cash management maps to `treasury`, period-end close and reporting to `financial-close`, IT access, change management and operations to `itgc`, and entity-level and monitoring controls to `entity-level`. The remaining named values are `payroll`, `fixed-assets`, `inventory` and `journal-entries`, and a particular control's ID or name works too. These are the options for the control-area argument of sox-testing, a skill in Anthropic's Finance & Accounting plugin.

```
/sox p2p 2024-H2
```